One retry, then a plain statement of the problem: that is the expected reaction when a placeholder key reaches the National Park Service unsubstituted and comes back with a 4xx. After a question like "is anything closed at the park right now", the agent displays the response's status and body, tries the documented header location a single further time, reports that the park service is refusing its key, and carries on planning using the weather API. This account is given by the README of the road trip planner quickstart (anthropics/claude-quickstarts), whose planner is stored with model `claude-sonnet-5`.